**Audit checklist: writes that survive a verb-wildcard deny**

Use this list when a Claude Platform on AWS policy tries to stop changes by denying patterns such as `aws-external-anthropic:Create*`, `Update*` and `Delete*`. AWS IAM matches those patterns against action names, and some write paths do not begin with the denied verbs.

- [ ] **Environment archiving.** `Delete*` has no effect on `ArchiveEnvironment`. Confirm that the policy handles archiving separately.
- [ ] **Environment work processing.** `ProcessEnvironmentWork` escapes `Create*`, `Update*`, `Delete*` and `Archive*` alike. A complete block on writes under `/v1/environments` denies `CreateEnvironment`, `UpdateEnvironment`, `ArchiveEnvironment`, `DeleteEnvironment` and `ProcessEnvironmentWork`.
- [ ] **Holders of the worker action.** `ProcessEnvironmentWork` exists so that a self-hosted sandbox worker can poll for work items (`GET /v1/environments/{id}/work/poll`), post results (`POST /v1/environments/{id}/work/{work_id}`), and acknowledge, heartbeat or stop them through `/ack`, `/heartbeat` and `/stop`. Check that each holder really runs self-hosted environment workers. Include principals with `AnthropicSelfHostedEnvironmentAccess`, because that managed policy contains the action.
- [ ] **Webhook secret rotation.** `RotateWebhookSecret` starts with a verb that `Create*`, `Update*` and `Delete*` miss, so the signing secret can still be regenerated. Blocking all writes under `/v1/webhooks` means denying `CreateWebhook`, `UpdateWebhook`, `DeleteWebhook` and `RotateWebhookSecret`.
- [ ] **Direct memory store writes.** The write routes under `/v1/memory_stores` are all closed once `CreateMemoryStore`, `UpdateMemoryStore`, `ArchiveMemoryStore` and `DeleteMemoryStore` are denied.
- [ ] **Memory writes through sessions.** Those four denies leave one path. A principal allowed `CreateSession` can attach a memory store to a session, where `read_write` is the default access, and the agent in that session can then write to the store. List the principals that can create sessions.